`/macro-brief` is a slash command provided by the FXMacroData plugin, which is listed in the Claude marketplace. It builds a sourced macro brief, meaning a macroeconomic briefing that carries its sources. The brief is drawn from two kinds of input, the releases that are available and indicator history. The command is one of six that the plugin includes.